**I came across something called GoPlus AgentGuard while looking for add-ons for Claude. What is it supposed to do?**

GoPlus AgentGuard is a plugin listed in the Claude plugin marketplace on claude.com. Its listing sums it up in one line: "Security guard for AI agents — blocks malicious skills, prevents data leaks, protects secrets." By that description, the plugin has three protective aims. It stops skills that are malicious, it keeps data from leaking, and it guards secrets. These are the listing's own claims about the plugin. The marketplace page for GoPlus AgentGuard also carries an "Add to Claude" link.